Nightly regression runs for a fitness-tracking app are handled by a testing agent on Claude Managed Agents. Some nights it explores screens for far longer than the team wants to pay for. A teammate who builds on the Messages API suggests copying his trick, a token allowance that the model counts down against.

That trick is a task budget, set in `output_config.task_budget` with the `task-budgets-2026-03-13` beta header. It is a beta feature of the Messages API on select models, and it is not available on Claude Managed Agents, so there is nothing to copy over.

The feature to use in Managed Agents is session budgets, which cap spend there. The unit differs from the teammate's setting: a task budget is counted in tokens, while a Managed Agents budget's amount is given in cents, so "500" means $5.